Priya runs monthly online presentations for a software company's customers, and she spends much of her day in Claude. She wonders whether she can look after those webinars there too, without opening a separate tool each time she needs something.

The Claude marketplace has a listing for Livestorm at claude.com/marketplace/plugins/livestorm. Its tagline reads "Manage and analyze your webinars from Claude." According to the listing, the plugin lets users manage their Livestorm events, sessions and attendees directly from Claude, which covers the three things Priya deals with: the event itself, each time slot in which it runs, and the people who sign up. To start, she opens the listing and uses its "Add to Claude" link, which opens in a new tab.